The AWS default credential chain is what the Anthropic CLI (`ant` 1.42.0 or later, newer for `ant apply`) uses to sign requests on Claude Platform on AWS. Commands go to the AWS gateway, SigV4-signed with whatever the chain finds: `AWS_PROFILE`, SSO, environment keys or a role. As an alternative, an API key generated in the AWS Console can be set as `ANTHROPIC_AWS_API_KEY` or piped to `--aws-api-key-stdin`. The browser sign-in `ant auth login` doesn't apply on this platform.